**Common mix-up: reading Anthropic managed pages for a Google managed project**

*What happened.* A developer was asked to add a second C# service next to one that already calls Claude through Google Cloud. She opened "IAM permissions for Claude Models on Google Cloud (Anthropic managed)" and began planning grants of `roles/claude.user`. Then she noticed that the existing service used `AnthropicVertexClient` and sent requests to URLs containing this path:

```
.../publishers/anthropic/models/{model}
```

*Diagnosis.* A client name containing `Vertex`, together with that URL path, identifies Claude Models on Google Cloud (Google managed), where Google operates Claude models within Agent Platform. The reference she had opened is named for the other offering, Claude Models on Google Cloud (Anthropic managed), where Anthropic operates the Claude API. It gathers that offering's permissions, its roles and its audit log types in one place. Her project's access comes from Agent Platform IAM roles.

*Why it is easy to slip.* The two names differ only in the parentheses, and both offerings use Google Cloud credentials and appear on the Google Cloud bill. Each one also has a separate getting-started guide that walks through a first request, so reaching a "first request" walkthrough does not show which offering it covers.

*Fix.* She switched to https://platform.claude.com/docs/en/build-with-claude/claude-models-on-google-cloud/google-managed, where the route has two parts: install an SDK, then make the first request. She also adjusted a model ID in her notes. On Google managed, models earlier than Claude 4.6 take `@` in place of the hyphen before the snapshot date, so `claude-haiku-4-5-20251001` became `claude-haiku-4-5@20251001`. Claude 4.6 and later models keep their Claude API IDs on both offerings.